The `design-mcp-workflow` skill in the partner-built Zoom plugin for Claude, from the anthropics/knowledge-work-plugins GitHub repository, ends its workflow with step 5: "Call out transport, auth, and client capability assumptions explicitly." The step follows the classification of the problem and the routing steps. It directs Claude to state these three kinds of assumptions openly when designing a Zoom MCP workflow, in which a client interacts with Zoom via tool calls.